**When the printed restore command is missing or doesn't help in Claude Code**

Sometimes Claude Code reports a corrupted configuration file without offering a `cp` command, and sometimes running the offered command leaves the same error. Start by correcting the JSON, provided your configuration is still in the file. Should that prove impossible, overwrite the file with a different `.claude.json.backup.<timestamp>` from `~/.claude/backups/` if you have one, or rename the file. A rename brings Claude Code up on default settings, without anything the file contained. All of these steps act on `~/.claude.json`.